**Mirroring transcripts so another machine can resume**

An agent conversation started on one machine can be picked up on another if its transcript is copied to a backend that you own. The Claude Agent SDK does this mirroring when a session store adapter is attached, named `session_store` in Python and `sessionStore` in TypeScript. On the second machine, keep the working directory (`cwd`) the same as in the first run, since that directory is what the store's lookup key is derived from.